RailCore is a connector listed in the Claude marketplace on claude.com. It answers Indian Railways questions inside a Claude conversation, drawing on both live data and timetable data. Its coverage includes train running status, station boards, trains between stations, seats, fares, coach position and PNR status, where a PNR is the reference number of a booking. RailCore also supports saved trips and alerts.